# Correcting a release gate that only searched for `MISMATCH`

Before each release, a developer ran a small shell gate over captured conversations from an agent on Claude Haiku 5.5. The aim was to confirm preserved thinking, the Claude API feature under which replayed `thinking` blocks stay valid only while the earlier conversation is unchanged. The gate ran the Python script below on each capture file, where it compares every request with the next one under the API's own ignore rules, and it passed whenever the word `MISMATCH` was absent.

```text
python3 shared/preserved-thinking-migration/prefix_diff.py captures/conversation-0001.jsonl
```

That rule has two holes.

**Hole one: thinking blocks are outside the verdict.** `MATCH` and `MISMATCH` describe content with the thinking blocks left out. Problems with the blocks are reported on a separate `!` chain line, printed as `CHAIN-BREAK`. It fires when already-sent turns return with their thinking blocks changed in a way the API rejects, meaning a block removed from the middle or blocks reordered. Summarized messages that were not removed also fire it. The line reports a break, and the script counts it in its exit status, so the gate should honor that status instead of treating the line as a warning.

**Hole two: a pair can pass with nothing tested.** Each pair prints `replayed thinking blocks in the later request: N`. If N is 0, no block was checked and the pair proves nothing. A harness that strips thinking commonly produces zeros, as does the first pair of a conversation.

**The corrected gate** fails on a `MISMATCH`, fails on a `CHAIN-BREAK`, and marks a capture as inconclusive when none of its pairs has N above 0. Its output stays private, because the script's attribution lines quote changed conversation content.